Who holds the stored data settles whether a Claude workspace has this form of Zero Data Retention. Where Anthropic stores encrypted copies of a workspace's prompts and responses, which is what Anthropic-managed storage does, the workspace falls outside it, encryption notwithstanding. Your own bucket is the requirement. The beta offering that sets this condition is Enterprise Frontier Safeguards (EFS), available to eligible organizations that use Claude's most capable models.